While tidying his Claude Code settings, Mateo, a data analyst, finds a version number that he never typed. It sits under a key called `minimumVersion`. Last week he had opened `/config` and moved **Auto-update channel** from latest to stable.

Claude Code wrote that line itself. Switching from `"latest"` to `"stable"` in `/config` asks whether to allow a downgrade or stay on the current version, since stable is typically about one week old. Mateo chose to stay, so Claude Code set `minimumVersion`, which keeps background auto-updates and `claude update` from installing any version below it.

He doesn't have to delete the key by hand if he changes his mind about the channel. When he switches back to `"latest"` in `/config`, Claude Code clears `minimumVersion` for him.